A Claude Platform workspace that's already serving customers needs preparation before the switch, because Anthropic can afterward refuse any request lacking an approved ID. Review what will change and when Access Transparency (the Compliance API record of Anthropic personnel's data access) turns on. Next, get those customers' user profiles approved, send their IDs, and relocate all other traffic. Only then turn on Enterprise Frontier Safeguards (EFS). The Default Workspace and Legacy zero data retention workspaces can't take this path, and workspaces linked to one customer have their own rules.